**Q: If I ask Claude for Teachers for "a lesson on magic-e," how much will it try to cover? And what about "r-controlled vowels"?**

The `k12-lesson-plan-creation` skill tells Claude to match a K–2 phonics lesson's scope to the request. A single-pattern introduction such as magic-e is a focused 30–40 minute lesson: a warm-up on the prerequisite sound, teaching the pattern, guided practice, independent practice and an exit ticket. It covers one pattern, such as a_e alone, and leaves the others for later lessons. Naming a whole category works differently. For r-controlled vowels, the lesson covers the category's distinct sounds: ar, or, and er/ir/ur treated as one sound. The longer full literacy block is reserved for teachers who ask for it.